**`claudeTag.bundles` (Anthropic TypeScript SDK, beta)**

`client.beta.organization.claudeTag.bundles` handles Claude Tag bundles in the Anthropic TypeScript SDK through four beta methods. `create` (POST) and `list` (GET) call /v1/organizations/claude_tag/bundles. `retrieve` (GET) and `update` (POST) take `bundleID` and call /v1/organizations/claude_tag/bundles/{bundle_id}. `list` returns `BetaClaudeTagBundlesPageCursor`, and the other three return `BetaClaudeTagBundle`. The resource has no `delete` method.

```typescript
await client.beta.organization.claudeTag.bundles.create({ ...params });
await client.beta.organization.claudeTag.bundles.list({ ...params });
await client.beta.organization.claudeTag.bundles.retrieve(bundleID, { ...params });
await client.beta.organization.claudeTag.bundles.update(bundleID, { ...params });
```